**Someone told me that shopping agents on Claude make every retailer's carts 35% bigger. True?**

Not as worded. The figure comes from Anthropic's Sep 2, 2026 changelog entry on its commerce agents blueprint, which says: "Retailers running shopping agents on Claude have seen carts up to 35% larger and shoppers 60% more likely to complete a purchase." The words "up to" make 35% the top of what had been seen, not a result for every retailer. Both numbers are Anthropic's report of what retailers had seen by that date. They concern shopping agents, which act for the customer, and not merchant agents, which act for the store.